The Smarter Drafter MCP splits the work of drafting a legal document between two parties. Claude gathers the information from the user and selects the template. Smarter Drafter generates the document, and its Claude marketplace listing says this generation is always deterministic. The listing describes the result as "identical to completing the form manually."